"No human review step is documented for [use case category]" is the level of detail expected when a shortfall against an AI regulation is recorded, as opposed to simply "more documentation". That description sits in an entry that pairs what the regulation says with what the company does now, according to the plugin's `CLAUDE.md`, its AI policy, use case registry or assessment practice. The entry rates the gap None, Partial or Full, gives the effort to close it, and weighs penalty range, enforcement likelihood and reputational risk. Claude writes one per requirement in Step 3 of the `reg-gap-analysis` skill, from the AI Governance plugin in Anthropic's claude-for-legal repository.